**What belongs in Claude memory tool files**

Files kept by the Claude API memory tool (`memory_20250818`, described as beta in a Claude Cookbook tutorial of May 22, 2025) should store task-relevant patterns rather than conversation history. They work best with a clear directory structure and descriptive file names, such as `/memories/concurrency_patterns/thread_safety.md`, and they should be reviewed and cleaned up periodically. Sensitive information, including passwords, API keys and PII (personally identifiable information), does not belong in them. Memory should also not grow unbounded or store everything indiscriminately.